**The design question: "How will Claude know if this action worked?"**

"How will Claude know if this action worked?" is the question that developers should always ask when designing an agent with the Claude API. It applies whether the agent works with files, APIs or user interfaces. The answer takes the form of tools and instructions that let Claude observe the results of its actions, which is what environment inspection means in practice.